**A `403` or `ENOTFOUND` error during a scheduled run**

An error such as `403` or `ENOTFOUND` is what a Claude Code cloud scheduled task gets when it requests a blocked host. Check the network policy of the task's cloud environment. If that environment is **Default**, its access level is **Limited** and the **Allow package managers** box is checked, which opens the default allowlist to its runs. Organizations under the unified HIPAA configuration don't get that allowlist. Cloud scheduled tasks are in research preview and used to be called routines.